`Your organization limits effort for <model>` is a Claude Code message telling you that your organization has capped the effort level for the named model. If your work needs a level above the cap, two steps follow. First ask an organization admin to raise the limit for that model, and then restart Claude Code once the admin has made the change.